**When a gap in Claude for Government analytics means zero**

Idle days, hours, members, products, and models are left out of Analytics API (beta) results; they don't appear as rows of zeros. The rows that do appear in `data` each stand for a single period and a single combination of grouped fields. A gap may be filled with zero if the period had ended by the time the figures run up to. With a value of `2026-11-07T04:00:00Z`, a missing daily row for November 6 qualifies, and one for November 7 doesn't. The field to compare against is `data_refreshed_at`.